Sending Glean a bad pagination cursor, or leaving out a required field, makes the request malformed. What the response body contains depends on the server: a Glean-compatible backend may explain with `{"detail": "..."}`, but real Glean usually sends something empty or unstructured. In the error table of Anthropic's enterprise-search skill (claude-tag-plugins repository), which documents the Glean Client REST API, this case is HTTP status `400`.